The Enterprise Admin Console is an Anthropic-hosted way to manage an organization's Claude Desktop 3P configuration centrally. Claude Desktop 3P is Claude Desktop set up to send model requests to the organization's own inference provider. Anthropic hosts the configuration, and administrators edit it in a browser. The console takes the place of two other delivery methods: deploying an MDM (mobile device management) profile to devices, or running a bootstrap server.